**How grant-rfp-writer indexes past submissions**

The grant-rfp-writer skill, one of the skills in Anthropic's Small Business plugin, indexes every past application or proposal that it gathers for an organization, won or lost. Each index entry records the funder or agency, the opportunity title and number, the date, the amount requested and the outcome. The entry also includes the score or debrief, if there was one.